A prompt taken out of an interactive explorer has to be actionable by a reader who never sees that explorer, so it needs enough context of its own. It should also read as a natural instruction instead of a dump of values, skip anything left at its default, and change live as the controls move. Clipboard copying comes from a button that briefly displays "Copied!". These are the prompt output and copy button requirements of Anthropic's `playground` skill in claude-plugins-official.